**Q: Where do I point a Claude Code cloud environment at my own Docker image so sessions boot from it instead of Anthropic's?**

In an Anthropic-hosted cloud environment you can't replace the base image entirely. There are two ways to get your tooling in. The first is a setup script, configured in the environment dialog at claude.ai/code, which runs before Claude Code launches and installs what you need on top of the provided image. The second is to run your own image as a container alongside Claude with `docker compose`. If you choose the container route, remember that the environment cache is a filesystem snapshot: pulled images carry over, but a running `docker compose up` stack doesn't, so start it per session by asking Claude or with a SessionStart hook.